**Q: I finally got Claude Cowork producing board slides the way our CFO likes. Plugin skills are fixed, though, right? So the other business units have to start from scratch?**

They aren't fixed. A plugin skill in Claude Cowork is a starting point that you can customize with your own practices, and you can also save a finished task as a skill of your own. Try this prompt:

```
Make what we've done in this task so far into a skill, or edit the /financial-statements skill with my feedback.
```

Here `/financial-statements` is a skill from the Finance plugin. The customized skill carries your three-slide structure, materiality line and the CFO's preferred framing. Share it with teammates so every business unit's pages look like one deck.